Claude Sonnet 5.5 (`claude-sonnet-5-5`) as executor, the model carrying out the task in the beta advisor tool, can consult eleven advisor models: Claude Mythos 5.2, 5.1 and 5, Claude Fable 5.2, 5.1 and 5, Claude Opus 5.6, 5.5 and 5, and Claude Sonnet 5.6 and 5.5. Its relationship with Claude Opus 4.8 and Opus 4.7 runs one way. Sonnet 5.5 may advise those two models, but neither may advise Sonnet 5.5.